The "Fast Decision Tree" in the UI Toolkit runbook of the partner-built Zoom plugin for Claude (anthropics/knowledge-work-plugins) maps three Zoom UI Toolkit symptoms to causes. A session that won't join points to an invalid or missing JWT (JSON Web Token) or to bad session config. A partially broken UI points to missing CSS or unsupported feature config. An app that works locally but fails in production points to a basePath or proxy mismatch.